"Turn department data into national programs" is a government use case that Anthropic presents for Claude. In it, Claude joins datasets held by different departments, shows where health and education outcomes overlap, and drafts briefs with interventions the departments can run together. Anthropic's sample prompt supplies district health reports and school enrollment data and asks for a brief for a Minister.